Every time Beatrix, an event coordinator, clicks her conference project in Claude Desktop on third-party (3P), she lands in a chat. She is trying to reach the screen with the project's instructions and folder, so that she can accept the custom instructions that came over from claude.ai.

That screen is the project's page, which lists the project's tasks and chats. It opens from the **Projects** page in one of two ways, depending on the project's card:

* If a **Folders and tasks** link appears under the card, the link opens the page. On these projects the card itself opens the project's chat.
* If the card has no such link, clicking the card opens the page.

Beatrix's conference card has the link, which is why clicking the card kept taking her to the chat. She clicks **Folders and tasks** and reviews the instructions there.